**Mixing flags and a heredoc to load a prompt file**

Name and model fit well on the command line when a Managed Agents agent is created with the Anthropic CLI, but a system prompt kept in a file has to arrive another way. A short YAML heredoc carries it, and `ant` inlines the file from there:

```sh
ant beta:agents create --name "Researcher" --model '{id: claude-sonnet-5-6}' <<'YAML'
system: "@./prompts/researcher.txt"
YAML
```

The detour is needed because plain scalar flags handle `@path` unreliably. Both `--system` on `beta:agents` and `--content` on `beta:memory-stores:memories` send the path as written.